**My string equality on `attested_at` and `created_at` is flaky. How should I line up a Security posture entry with a stored activity?**

Parse both and compare them as times. Where the Compliance API's Security posture response shows an attestation, `attestation.attested_at` is the same time as the `created_at` of the newest `attested`, `changed`, or `renewed` activity.

Two identifiers complete the match. The response's `organization_id` equals the activity's `organization_uuid`; the activity's own `organization_id` carries the `org_` prefix, so don't join on it. And `controls[].id` equals `control`, except that an activity naming `mdm_cowork_required_organization` counts for `mdm_chat_required_organization`. In Python, with `parse_time` as your own timestamp parser and `entry` as one item of `controls`:

```python
same_org = response["organization_id"] == activity["organization_uuid"]
same_time = (
    parse_time(entry["attestation"]["attested_at"])
    == parse_time(activity["created_at"])
)
```